A developer who wants Claude to follow a packaged, repeatable procedure can get that behavior in Claude Code or through the Claude API. On the API, the capability is in beta and is open to every user working with the code execution tool. In both places the feature is called skills, meaning folders containing instructions, scripts, and resources that Claude loads when a task calls for them.